One overloaded web page does everything in a prototype assistant for board-game designers: it draws the chat bubbles, stores the history in the browser, and loops over model calls while a small server runs dice simulations. Claude Managed Agents (beta) allows a cleaner two-part design. A session, meaning a running agent instance within an environment, takes the server-side half: it runs the agent loop, holds the transcript, runs tools in a sandbox and streams events. A chat framework takes the other half, rendering the chat surface and the events that arrive. The designer's page keeps only display work, and the simulations become tool calls inside the sandbox. Three runnable apps in the `anthropics/claude-quickstarts` GitHub repository follow this split, using Vercel's Chat SDK, assistant-ui and CopilotKit with AG-UI.